A hotel chain's concierge service has thousands of near-identical assistant definitions in its account, one for each guest request, and every request starts a little slower than it should. The request handler begins with `agents.create()`.

In Claude Managed Agents, `agents.create()` is setup work that happens once. Calling it on every invocation piles up orphaned agents and pays the creation latency for nothing. The fix is to split setup from runtime. A setup script, or a block guarded by `if agent_id is None:`, creates the agent and saves the returned `agent_id` in a config file, an environment variable or a secrets manager. Another route is to define the agent as a version-controlled file and sync it with `ant apply`, which records the ID in `claude-lock.json`. Each guest request then loads the stored ID and calls only `sessions.create()`.